Keeping a shared secret out of a workload's storage is possible when its Okta service app federates to the Claude API through Workload Identity Federation. The administrator registers the workload's public JWK with Okta, and the workload authenticates with its key pair. An environment that is able to hold a client secret securely may use a secret instead. The method without a stored secret is `private_key_jwt`, labeled **Public key / Private key** among Okta's client authentication options.